Remove Plugin Installation Setting belongs to Anthropic's organization Plugins API and deletes an installation setting, the record of which members a Plugin is for. It works on Plugins owned by the organization, and it removes the Plugin's own setting either for the whole organization or for one RBAC Group. The call uses the DELETE method:

```
DELETE /v1/organizations/plugins/{plugin_id}/installation_settings/{target}
```